# Study notes: four Claude for Legal plugins, and how agents and connectors support them

Four of the advisory plugins in anthropics/claude-for-legal deal with regulation, AI, employment and intellectual property.

`regulatory-legal` follows changing rules. It has a watcher for regulatory feeds, a policy diff, a tracker for gaps, and a tracker for NPRM (notice of proposed rulemaking) comment periods.

`ai-governance-legal` applies to a team's use of AI. It checks use cases against the team's registry, produces impact assessments across the regimes in scope, reviews vendor AI, and performs reg-to-policy gap analysis.

`employment-legal` raises jurisdiction-specific flags when reviewing hires and terminations. Its remaining functions are internal investigations, worker classification, policy drafting with state supplements, and a leave tracker spanning FMLA, CFRA, PFL and ADA.

`ip-legal` spans trademark clearance and portfolio tracking, IP clause review and OSS (open-source software) compliance. It also triages FTO (freedom-to-operate) questions, drafts and triages C&D (cease-and-desist) letters, and handles DMCA takedowns and counter-notices.

Two mechanisms extend Claude for Legal plugins beyond work that a user starts by hand:

- **Agents** live in `<plugin>/agents/`, in plugins that have them. They are workflows triggered by a schedule or an event, and they run in the background, then write a file or post to a channel. The reg-change monitor, the docket watcher and the renewal watcher are examples.
- **Connectors** are MCP (Model Context Protocol) servers, configured per plugin in `.mcp.json`. They wire Claude to a team's data in CLM and DMS systems (contract and document management), e-discovery tools, research platforms and productivity software.

The README states that these plugins aid an attorney's own analysis and do not represent Anthropic's legal positions.